**Worked example: from March figures to sentences an owner can use**

The month-end-prep skill of Anthropic's Small Business plugin includes a sample profit-and-loss (P&L) narrative for Cascade Candle Co., a sample candle business, covering March 2024. It starts from key figures compared with the prior month plus a few drivers, and rewrites them in plain language addressed to the owner. Three of those conversions are traced here.

*Revenue.* The input is USD 18,400 against February's USD 15,200, a 21% month-over-month rise, with a spring collection launch on March 8 as the driver. The narrative credits the launch and then identifies the item: "The Lavender + Sage three-pack was your top seller, accounting for roughly a third of units." The example counts this as a strength, because it names a specific product instead of referring generically to "top sellers".

*Gross margin.* Cost of goods sold (COGS) was USD 7,360 against USD 5,776, taking gross margin from 62% to 60%. The example holds that such margin compression should be explained in concrete dollars and not only in percentages. The narrative therefore names the cause, a new beeswax supplier charging about 8% more than the previous one, and puts the effect at roughly USD 200/month at current volume. It calls this "not alarming" but suggests a conversation with the supplier or a price comparison before the next order.

*Deposits.* The narrative tells the owner that USD 2,800 in deposits from the Petal & Bloom wholesale order relates to goods that haven't shipped, and that "those aren't revenue until delivery." The example describes deposits of this kind as a common blind spot for small businesses.